Mei is building a fitness coaching bot on Linux that should watch each participant's camera. She found the video helper in the Zoom Video SDK, called `startVideo()`, and is puzzled that no participant footage arrives.

The Video SDK Linux guide in the Zoom plugin, from Anthropic's knowledge-work-plugins repository, explains the split. Helpers control the application's own streams and actions, so `startVideo()` starts her bot's video. To receive other participants' data, the application subscribes to their pipes or canvas. A pipe belongs to a user object, which she gets from `onUserJoin`:

```cpp
IZoomVideoSDKRawDataPipe* pipe = user->GetVideoPipe();
pipe->subscribe(ZoomVideoSDKResolution_720P, videoDelegate);
```

In this code `user` is an `IZoomVideoSDKUser*`, and `videoDelegate` is her implementation of `IZoomVideoSDKRawDataPipeDelegate`, which receives the frames.